For a request that Claude declines to be resent automatically to a fallback model by the Anthropic SDK, send it through the beta Messages interface. Java code calls `client.beta().messages()`, PHP code uses `$client->beta->messages`, Go and C# code use `client.Beta.Messages`, and Python code uses `client.beta.messages`. Requests on that path that end with `stop_reason: "refusal"` are the ones handled by the SDK's built-in interceptor, the refusal-fallback middleware, provided you have registered it.